After upgrading his fleet, Nikolai notices that workers scheduled to wind down hold on to a task for a moment after Claude has finished answering. On his older version they let go immediately, and he wonders whether something is stuck.

This is expected in Claude Code self-hosted environments, in public beta on Team and Enterprise plans and off by default. A runner, the process that executes sessions, releases its active sessions when it reaches its `--retire-at` time. A session that is mid-turn is released after that turn finishes, but the runner first waits for the session's process to report the turn's end to Anthropic. `SELF_HOSTED_RUNNER_POST_TURN_SETTLE_MS` bounds that wait.

Before v2.1.280, the runner released the session as soon as the turn finished, which matches what Nikolai remembers. A turn that outlives the host's destruction is still lost.